**Design note: create-only writes in the EFS Amazon S3 bucket**

The Terraform file for a customer-held Enterprise Frontier Safeguards (EFS) bucket on Claude Platform makes some writes create-only. The mechanism is the `If-None-Match` header: when a write carries it, S3 refuses the write if the object name is taken. An IAM condition makes the header mandatory:

```hcl
Null = { "s3:if-none-match" = "false" }
```

Three write statements use that condition, and each also requires SSE-KMS (`aws:kms`) and the bucket key's full ARN.

1. **Transcripts.** Under the policy `anthropic-efs-transcripts-<bucket_name>`, a session whose source identity (its declared purpose) is `anthropic-efs-transcripts` puts objects in `transcripts/*`.
2. **The setup probe.** The same role, acting as `anthropic-efs-transcripts-check` for the setup check, writes a test object by the same rules. Its S3 reach is `transcripts/test-setup/*` alone. Within that prefix it can also list versions and clean up through `s3:DeleteObject` and `s3:DeleteObjectVersion`.
3. **Review summaries and notices.** The review role adds objects to `review-summaries/*` and `review-notices/*` and can only create new ones there.

Review cases are the exception among the writes of these two roles. The policy `anthropic-efs-review-<bucket_name>` lets the review role write `review-cases/*` with SSE-KMS and the named key, and the header is not a condition of that write. The role can also read and list cases, along with `review-responses/*`. For responses the question of overwriting doesn't arise, as the review role may neither write nor delete there.